**Decision guide: choosing a command in the Legal Productivity Plugin**

In-house counsel using Anthropic's Legal Productivity Plugin (from the anthropics/knowledge-work-plugins repository) can pick a slash command by asking what has landed on the desk.

**Is it a contract that needs negotiating?** Run `/review-contract` and upload it. Tell the plugin which side you are on, when the deadline falls and which areas matter most. The output is an analysis of each clause with a GREEN, YELLOW or RED flag, and the YELLOW and RED items come with specific redline language, meaning suggested edits.

**Is it an incoming non-disclosure agreement (NDA)?** Use `/triage-nda` for rapid pre-screening against standard criteria, pasting or uploading the text. The same colours appear, and here they decide routing for the whole document: a GREEN NDA gets standard approval and goes for signature, a YELLOW one has specific issues for counsel to review, and a RED one has significant issues that call for full counsel review.

**Is it a routine inquiry?** If it is a data subject request, discovery hold, vendor question, NDA request or a custom category your team has defined, this command drafts from your configured templates:

```
/respond [inquiry-type]
```

**Do you need to get informed?** The `/brief` command generates contextual briefings in three modes. Choose `/brief daily` for a morning overview of legal-relevant items, `/brief topic [query]` when one legal question needs research, and `/brief incident` when a situation is developing and a rapid brief is wanted.

None of these commands delivers legal advice. The plugin's disclaimer calls for review by licensed attorneys before AI-generated analysis is relied upon for legal decisions.